**Q: We're taking our Zoom integration to both iPhone and Android. What does each platform need that might catch us out?**

The Zoom plugin, a partner-built plugin in Anthropic's knowledge-work-plugins repository, lists two points for each mobile platform in its known-limitations reference.

On iOS, a Zoom integration requires camera and microphone entitlements, and background audio requires special configuration of its own.

On Android, the integration requires runtime permissions for the camera and the microphone, meaning permissions requested while the app is running. ProGuard rules may also be needed. The reference words that last item as a possibility, whereas it states the iOS entitlements, the iOS background audio configuration and the Android runtime permissions as requirements.